**Briefing: Monitoring the Claude Code Agent on ECS**

*Subject.* The AWS CDK stack in Anthropic's riv2025-long-horizon-coding-agent-demo repository, built for the AWS re:Invent 2025 demo and since archived. It runs the Claude Code Agent on ECS Fargate with EFS for persistent file storage.

*What ships by default.* Two CloudWatch alarms come with the stack. High CPU fires above 90% for 2 periods, and High Memory uses the same threshold, above 90% for 2 periods.

*What is left to the operator.* The infrastructure README suggests adding alarms as needed for depleted EFS burst credits, an unhealthy service and task failures. It also suggests building custom CloudWatch dashboards for ECS CPU and memory utilization, EFS throughput and IOPS, log insights queries, and the custom metrics SessionSuccess and SessionDuration.

*Permissions behind the data.* The container runs with the Task Role, one of the stack's IAM roles. That role can write logs through `logs:CreateLogStream` and `logs:PutLogEvents`, and publish metrics through `cloudwatch:PutMetricData`, scoped to the `ClaudeCodeAgent` namespace. Its remaining permission, `elasticfilesystem:Client*`, is scoped to the specific EFS file system.

*Related practices.* Two of the README's seven best practices concern observability: enabling Container Insights for detailed metrics and setting up alarms on resource utilization. The other five are using context variables instead of hardcoded configuration, tagging all resources with Project/Environment, applying removal protection (RETAIN) to production EFS and ECR, storing API keys in Secrets Manager without ever hardcoding them, and pinning the CDK version in `package.json`.